**Q: New to this plugin. What does rfq-to-quote do when the customer sends no drawing at all?**

Claude for Manufacturing's `rfq-to-quote` skill has three geometry paths that don't build from a drawing.

Path `A` covers text only. The model is built from the text with the same calls as the drawing path, C2, and every dimension is marked `from_text`. It supports a ROM (a rough order-of-magnitude figure) only, never a firm quote.

Path `C1` covers a STEP file with no drawing. The STEP is imported and read, and nothing is generated. STEP import through the connector is unverified.

Path `none` covers a repeat part. Nothing is built; the line is priced from its routing or actuals after Gate 3, the estimator's review, or it goes back as a question.